Did a colleague already register Anthropic's application before going on leave? The developer of a pet-adoption matching assistant can't see it in the Azure portal's default list and needs to know before linking the shelter's own key to Claude.

For a customer-managed encryption key (CMEK) in Azure Key Vault, Anthropic's service principal must exist in the Entra tenant. To look for it, go to **Microsoft Entra ID > Enterprise applications**, clear the default application-type filter, and search for `anthropic-cmek-client-us`.

To create it, run this command and copy the `id` field from the output:

```bash
az ad sp create --id 8635ae1a-3e5d-44e8-a4ed-e0f614466f87
```

If it exits with an "already exists" error, fetch the `id` this way instead:

```bash
az ad sp show --id 8635ae1a-3e5d-44e8-a4ed-e0f614466f87 --query id -o tsv
```

The Azure CLI role assignment on the key takes that `id` as `--assignee-object-id`.